Priya, a platform engineer, is writing her first script to pull error data from her team's monitoring account, and she does not know what address to call or how to prove who she is. The `sentry-api` skill, part of the `sentry` plugin in Anthropic's claude-tag-plugins GitHub repository, answers this in its endpoint reference, `sentry/skills/sentry-api/references/api.md`. All Sentry REST API requests go to `${SENTRY_URL}/api/0/`, and each one carries a bearer token in the `Authorization` header. A request that has a body also needs a JSON content type:

```
Authorization: Bearer ${SENTRY_TOKEN}
Content-Type: application/json     # on any request with a body
```

A plain read such as `GET /api/0/organizations/` needs only the first header, while an update that sends a JSON body needs both. For Sentry's official API documentation, the reference points to `https://docs.sentry.io/api/`.